A Microsoft Foundry deployment of a Claude model returns an error when a request carries a `speed` value that the deployment does not support. This holds even when the underlying model supports that speed. Claude Opus 5.5 has fast mode, the option for higher output tokens per second, yet a `claude-opus-5-5` deployment rejects `"fast"`. Fast mode requests for that model go to a `claude-opus-5-5-fast` deployment, with `speed` left out.